**`otlpEndpoint` and Code sessions over SSH**

`otlpEndpoint` names the collector address where Claude Desktop on 3P (third-party deployments) sends OpenTelemetry logs and metrics, and Code sessions on an SSH host send there too. For those sessions to export, the SSH host must be able to reach the address. If the configured address is a loopback address, sessions over SSH send nothing to it.